A comic-book scripting tool tried to have another model finish a scene that Claude had refused partway, and the API answered 400. The developer assumes that the discount is gone and prepares a full-price resend.

One step comes before that. Under fallback credit (Claude Platform beta, header `fallback-credit-2026-07-01`), a retry that sends the refusal's token is billed at cache read prices. When the continuation retry, which appends the partial assistant response, is rejected with a 400 error, the next attempt sends the original, unchanged messages with the same token. The credit can still be redeemed that way. In Python:

```python
response = client.beta.messages.create(
    model="claude-opus-4-8",
    max_tokens=1024,
    cache_control={"type": "ephemeral"},
    messages=messages,  # original messages, no partial reply
    fallback_credit_token=token,
    betas=["fallback-credit-2026-07-01"],
)
```

Only after another 400 does a tokenless, normal-price retry follow, and only when no server tools have run.